A field with alternative shapes needs the right keyword in Claude structured outputs. Writing the alternatives with `oneOf` produces a 400 error, and so does excluding a shape with `not`. The supported way to list alternatives is `anyOf`, provided that keywords like `type` and `properties` stay out of the same schema object. This fragment is rejected with a 400 for that reason:

```json
{
  "type": "string",
  "anyOf": [{ "format": "date" }, { "format": "time" }]
}
```

A `title` or `description` in that position causes no error. Claude 5.5 and earlier models differ on some schema rules.